A two-person team behind a stargazing app signed up in the Claude Console on their own, with no larger company account above theirs. They want a simple log of account events and wonder whether their setup rules it out.

Their organization is what Claude Platform calls standalone: a Claude Console organization with no parent organization. It cannot create a Compliance Access Key (`sk-ant-api01-...`), so any Compliance API error fix that says to create one does not apply to this team.

The event log is still possible. A standalone organization can query the Activity Feed at `GET /v1/compliance/activities` with a Console Admin API key (`sk-ant-admin01-...`) sent in `x-api-key`. The condition is that the key was created while the Compliance API was enabled. A key made while it was not enabled lacks `read:compliance_activities` and gets a 403.